# Worked Example: Planning Blog Content with SearchFit SEO

Suppose a writer runs a gardening blog and uses SearchFit SEO, a search engine optimization (SEO) plugin for Claude Code. The goal is to get from a loose set of keywords to articles in more than one language.

The writer can begin without any command by typing a natural-language request:

```
create a content strategy for my blog
```

SearchFit SEO responds to requests like this one by activating the relevant skills automatically. The plugin also has an autonomous agent for planning, the Content Strategist, which builds full content plans. It is one of 3 agents. The other two are the Competitor Analyzer, which identifies market opportunities, and the SEO Auditor, which writes scored audit reports.

Next come the keywords. The `/keyword-cluster` command expects a comma-separated keyword list, such as this one:

```
tomato seeds, how to prune roses, buy garden gloves
```

It sorts the keywords into groups by intent and maps them to content types.

For the writing stage, the writer turns to `/create-topic` and `/create-content`. This pair of commands researches topics and generates SEO-optimized articles.

Other languages are the last step. Running `/translate-content` provides multilingual localization.